**Q: Our team wants to put "we always have a human review AI outputs" in the AI policy because it sounds reassuring. Would the policy-monitor skill in claude-for-legal go along with drafting that?**

Its drafting standards warn against that very sentence. The policy-monitor skill, part of the AI Governance plugin (ai-governance-legal) in the anthropics/claude-for-legal repository, tells Claude not to draft commitments the team can't keep. It uses "we always have a human review AI outputs" as its example, noting that the statement is broken the moment one automated workflow ships.

The skill exists to catch drift between what an AI policy says and what the organization does. An automated decision deployed where the policy implies human oversight is one of the things its weekly sweep flags in saved AI impact assessments.